An MCP (Model Context Protocol) tool can declare a schema, called `outputSchema`, for the structured results it returns. The Rust SDK crate `rmcp` does not validate results, so a client that wants the check has to perform it on its own. The Rust client in the 2026-07-28 tutorial compares each structured result with the tool's declared schema by means of the `jsonschema` crate, added to `Cargo.toml` like this:

```toml
jsonschema = "0.59"
```